**Counting results in the Linear GraphQL API**

*Q: I only need the number of issues that match my filter. I assume I can ask for `totalCount` on the `issues` list?*

That field isn't there. The linear-api skill's reference in the anthropics/claude-tag-plugins repository states that Linear's list fields, called connections, expose only `edges`, `nodes` and `pageInfo`, and that no Linear connection type has `totalCount`. Getting a count means paginating through the results and counting the `nodes` yourself. One exception exists: the search payloads `searchIssues`, `searchProjects` and `searchDocuments` do return `totalCount`. A filtered `issues` query is an ordinary connection, so it has to be counted page by page.